Per-token Claude rates can't always be recovered from an organization's analytics reports. One such case arises when `/v1/organizations/analytics/cost` and `/v1/organizations/analytics/usage`, the two Usage and Cost Analytics API endpoints used for the calculation, cover nothing but usage credits. That limit applies to both endpoints on seat-based Claude Enterprise plans. An auditor working with such an organization should check whether the derivation is possible, and request the rates from the user if it isn't.